Stale data is the symptom at a gardening-advice app. The developer wrote a small disk cache that saves every block of hashes fetched from the Access Transparency log, forever, and the newest blocks now lag behind the growing log.

The transparency log (beta) serves two kinds of tile from `GET /v1/compliance/transparency_log/tile/{level}/{index}`, and the response headers say how to treat each:

- Full tiles are immutable and arrive with `Cache-Control: private, max-age=604800, immutable`.
- Partial tiles, requested with the `.p/{width}` suffix, are superseded as the tree grows and arrive with `Cache-Control: private, no-store`.

Her fix is to honor these headers. She reuses full tiles from a private cache and stops storing partial ones. Entry bundles, the tiles that hold leaf entries, follow the same caching rules.